**Q: Our targets are data-heavy. When S&P Global's IB/M&A tear sheet has too much content, what gets dropped first?**

A: The tear-sheet skill's reference targets two pages maximum; both may be filled, but nothing may spill to a third. Cuts follow a fixed order, each completed before the next begins:

1. Omit Ownership Snapshot entirely.
2. Cut Comparable Sector Transactions (precedent deals), keeping the company's own M&A.
3. Compress Business Relationships to the top 3 competitors plus the top 2 each of suppliers, partners and customers, with descriptors reduced to parenthetical only.
4. Merge Net Debt/EBITDA from Capital Structure into the Financial Summary as a single row.
5. Reduce Trading Comps to 3 peers.